**Worked Example: Pricing a Job on Claude Opus 5.5**

Anthropic prices Claude Opus 5.5 per million tokens, with separate rates for different kinds of token. Input costs $4 and output costs $20, which is 20% less than Claude Opus 5. Cache reads, meaning input served from a cache rather than processed as new, cost $0.20, a 60% drop from Opus 5. That $0.20 rate belongs to Opus 5.5, because the price of a cache read differs by model.

Suppose a job uses 3 million new input tokens, 1 million output tokens and 10 million cache-read tokens. Those three items come to:

- Input: 3 × $4 = $12
- Output: 1 × $20 = $20
- Cache reads: 10 × $0.20 = $2

The sum is $34, of which $32 is input and output.

Now consider the same input and output in fast mode. This research preview runs up to 2.5x faster in Claude Code and on the Claude Platform, at $8 per million input tokens and $40 per million output tokens. Input becomes 3 × $8 = $24 and output becomes 1 × $40 = $40, for $64. That is double the $32 at standard rates.

The 20% price cut is a different number from Anthropic's overall cost claim. The company says Opus 5.5 costs about 40% less to run than Opus 5 on typical workloads, while performing at the level of Claude Fable 5.1 on most work.